At a small robotics startup, the operations lead looks after developer machines running different operating systems. She wants one Claude Code policy file that she can use across all of them without choosing a format tied to a particular platform.

Among the MDM examples in the anthropics/claude-code repository, `managed-settings.json` is the template listed for any platform. She deploys it to the system config directory, the location Claude Code's documentation gives for managed settings.

Out of the box, the file carries only the minimal example setting `permissions.disableBypassPermissionsMode`, so she edits it to match what the team needs. The template is community-maintained and may be unsupported or incorrect, which leaves the correctness of her deployment up to her. Once in place, settings deployed this way sit at the top of the precedence order, and users cannot override them.